How much gets read in a Claude Code session depends mostly on how much Claude has to work out for itself. A vague request such as "the tests are failing" means searching first, and the grep results and opened files stay in the context after they stop being useful. Naming the file skips the search but still takes a single Read call. Writing `@utils.test.ts` removes that call too, because Claude Code attaches the file up front. Context usage for the file is unchanged, and doing it again later generally adds a duplicate, so the @-mention belongs once per conversation.